**Keeping tool execution alive through quiet stretches**

An event-venue booking agent pauses for a manager's approval, and managers often take a long while to respond. The developer wants the Go code that executes the booking function to keep waiting instead of ending because nothing has happened.

The Claude Managed Agents session tool runner in the Go SDK (beta), which runs allowed custom tool calls, accepts a `MaxIdle` option. Setting it to a pointer to a zero duration means no idle timeout:

```go
runner := client.Beta.Sessions.Events.NewToolRunner(runCtx, session.ID, anthropic.SessionToolRunnerOptions{
    Tools:   []anthropic.BetaTool{bookRoom},
    MaxIdle: anthropic.Ptr(time.Duration(0)),
})
defer runner.Close()
```

`bookRoom` is the app's tool. The exact value is `anthropic.Ptr(time.Duration(0))`. The runner can still be stopped: `runCtx` is a cancellable context, and in the standard pattern it is cancelled when the app's own event loop returns.